"Review requests" in Organization settings > Usage is where Admins and Owners of seat-based Claude Enterprise plans handle members' requests for more usage. It opens a modal listing each requester, their current seat, and the time they asked. Clicking "Increase limit" next to a request approves it. Admins and above also get a daily email containing all of the organization's outstanding requests.